`CMA_INFERENCE__GATEWAY__URL` corresponds to `inference.gateway.url`, the destination for model calls when a self-hosted Claude Managed Agents server runs with `inference.provider: gateway`. The value is required and has no default. Its shape depends on `inference.gateway.format`. Under `bedrock-invoke` or `vertex-raw-predict`, the placeholder `{model}` shows where the model ID goes. Under `vertex-raw-predict`, the URL must also end in `/{model}:rawPredict`.

```yaml
inference:
  gateway:
    format: vertex-raw-predict
    url: "https://gateway.example.com/{model}:rawPredict"
```